**Setting and resetting rate limits for one Claude Console Workspace**

Returning a Claude Console Workspace to the organization's rate limit is done by saving an empty form. Select a model, leave every field blank in the Edit workspace rate limits modal, and click "Save". Giving the Workspace its own values uses "Edit", with a limit set per model tier and limit type. Both tasks start by choosing the Workspace in the dropdown on the Rate limits page, located at platform.claude.com/usage/limits.